The check came back clean, yet Mei's Claude Code add-on doesn't load. She is a front-end developer, and she had assumed that a passing result ruled out mistakes in her handler registrations.

Her add-on is a mod, a Claude Code plugin (v2.1.287 or later) that registers hooks on named events, and the check was `claude plugin validate`. Validation doesn't catch every typo in event names. Misspelling `tool.call` as `tool.calls` fails with `"tool.calls" is not an event`. Misspelling it as `tol.call` passes validation, and the mod then doesn't load.

The remedy is to compare each event name with the type definitions generated for her build. Claude Code writes them into a mod's `.claude-plugin/types/` directory when it loads the mod from `--plugin-dir` in an interactive session, or loads one that Claude wrote. `claude-code/index.d.ts` there declares every event, so Mei searches it for each name she uses.